# Lab Notebook: Late Rounds of Tuning a Claude Invoice-Extraction App

These are illustrative notes from eval hill-climbing, the practice of changing a Claude-powered app, re-running a fixed eval and repeating. Cost is a guardrail in this loop, so the app owner set a spending ceiling at the start.

**Round 6, planning.** I have two candidates. The first rewords one sentence about date formats. Even if it fixed every case it targets, the gain would fall inside the noise floor, the run-to-run variation of the score. Keeping or reverting it would be mostly chance, and several such edits in a row would use up full passes while teaching us nothing. Dropped.

The second is a hypothesis: multi-page invoices fail because the app stops at the first total it sees. The patch touches the system prompt and two tool descriptions. That is still one idea, since "one idea per round" counts hypotheses about why cases fail, not places edited.

**Round 6, temptation.** A colleague wants a currency fix included too. It is unrelated. With both in, a gain could not be credited to either edit, and after a loss I would not know which to revert. It waits for round 7.

**Round 6, spend check.** I recomputed cumulative spend from all the `results.jsonl` files, then added the billed usage of the failed attempts in `errors.jsonl`. This total gets compared with the ceiling every round. Round 7 would push it over.

**Round 6, decision.** The score on the held-out test set is clearly still climbing. Running past the ceiling unasked is wrong, and so is halting without offering to go on. I sent the owner the numbers and asked whether to continue. Round 7 starts only on a yes.